Dmitri wants a spreadsheet with a row for each blind skill test, showing who won, how well each run obeyed its skill, and how each run unfolded. He needs the exact nested field names.

Three objects in the JSON output of the skill-creator Post-hoc Analyzer agent hold these values. `comparison_summary` contains `winner`, `winner_skill`, `loser_skill` and `comparator_reasoning`:

```json
"comparison_summary": {
  "winner": "A",
  "winner_skill": "path/to/winner/skill",
  "loser_skill": "path/to/loser/skill",
  "comparator_reasoning": "Brief summary of why comparator chose winner"
}
```

`instruction_following` has a `winner` entry and a `loser` entry, and each holds a `score` and an `issues` list. `transcript_insights` contains two strings, `winner_execution_pattern` and `loser_execution_pattern`, which in the template trace a run as steps joined by arrows.